**Authenticating to Claude on Google Cloud**

To authenticate a curl request to Claude's Messages API (beta Create a Message) on Google Cloud, the sample calls place an access token in the `Authorization` header as a bearer token. It makes no difference whether the platform is Google Cloud (Anthropic managed) or Google Cloud (Google managed), since both write `-H "Authorization: Bearer $(gcloud auth application-default print-access-token)"`. The token comes from gcloud application default credentials.